**Q: Python Agent SDK: is there a proper type for rate limit messages? And is usage available per turn?**

Yes on both counts, starting with version 0.1.49 of the Claude Agent SDK for Python. That release added `RateLimitEvent`, a typed message for rate limit events, giving your code a specific type to recognize when one arrives.

Per-turn usage came in the same version. Version 0.1.49 preserved per-turn `usage` on `AssistantMessage`, the message type for the assistant's replies, so you can read usage turn by turn from those messages. If either one is missing in your project, confirm that the installed `claude-agent-sdk` package is 0.1.49 or newer.